In his first week at a firm, a paralegal is told to put a matter's project number on a form. He doesn't know the number, which applications he can open, or where the reports are kept. The firm works in the Epiq Access platform, and the Epiq Access plugin for Claude covers all three gaps through plain questions. Its marketplace listing pairs each use with an example. To identify active projects and key details, he can ask, "What's the project number for the Henderson matter?" To identify available workspaces and applications, the example is "What apps do I have access to?" To discover reports and open dashboards, it is "Show me my dashboards." He swaps in the name of his own matter for the first question. The listing says such questions find data without navigating the platform.